FDA-Clinical-Protocol-Template.md is an asset of the clinical-trial-protocol skill, part of the healthcare plugin in Anthropic's GitHub repository anthropics/healthcare. It offers a suggested protocol format for Phase 2 and 3 clinical trials funded by the National Institutes of Health (NIH) and run under an FDA Investigational New Drug (IND) or Investigational Device Exemption (IDE) application. Its Section 6, Study Intervention, includes subsection 6.1.1 (Study Intervention Description), subsection 6.1.2 (Dosing and Administration) and subsection 6.2.1 (Acquisition and accountability).